An `ask` found in a session's event history is still a pending tool call if it has no confirmation and no result. In Claude Managed Agents (beta), `ask` is the evaluated permission of a call that paused for the client's decision. A reconnecting Java client answers such historical calls exactly as it answers live ones, with a tool confirmation event:

```java
client.beta().sessions().events().send(session.id(), EventSendParams.builder()
    .addEvent(BetaManagedAgentsUserToolConfirmationEventParams.builder()
        .toolUseId(toolUseId)
        .result(BetaManagedAgentsUserToolConfirmationEventParams.Result.ALLOW)
        .build())
    .build());
```

`toolUseId` is the paused call's id. `Result.DENY` refuses the call, and it is the choice to make when the client runs unattended.